A product manager watches the list of unbuilt features grow each quarter and wants to know whether other companies with systems that cannot fail have faced the same squeeze. Medgate did, before its Claude Code pilot. According to Anthropic's case study, the telemedicine provider's engineering team was under mounting pressure to speed up development while keeping the reliability that healthcare demands. Its feature backlog kept growing, and regulatory requirements kept evolving. Stefan Vogel, Head of Product Development, put it this way: "Our development cycles were becoming bottlenecks to healthcare innovation." He added, "We needed to deliver faster while ensuring our existing systems remained bulletproof." Medgate then partnered with the consulting firm OWT to test Claude Code across its development workflow in a three-month pilot.